A summary of 3–5 sentences on the period's biggest movers accompanies the line-by-line commentary table, so a reader of the month-end close package gets both a brief narrative and the detail for each flagged line. Together, the table and the narrative form the output of variance-commentary, a skill in the month-end-closer agent plugin of Anthropic's GitHub repository anthropics/financial-services.